**Briefing: the Fantastical plugin for Claude**

Fantastical is one of the plugins listed in the Claude marketplace, and its page is at claude.com/marketplace/plugins/fantastical. The plugin works with Fantastical for Mac. Its listing describes it in one sentence: "Read events and tasks, create new items, make basic edits, and delete items from Fantastical for Mac." The page also carries an "Add to Claude" link, which opens in a new tab.

That description names four kinds of action:

1. Reading events and tasks.
2. Creating new items.
3. Making basic edits.
4. Deleting items.

The listing qualifies the third action: the edits it promises are "basic" ones.

A tool, in this setting, is a named operation that the plugin makes available to Claude. The Fantastical plugin provides five of them, listed in this order:

- `queryCalendars`
- `queryCalendarItems`
- `createCalendarItem`
- `deleteCalendarItem`
- `modifyCalendarItem`

Two of the five names begin with `query`, while the other three begin with `create`, `delete` and `modify`. Four of the names refer to calendar items, and `queryCalendars` is the only one that refers to calendars themselves. The two query tools have plural names, and the three remaining tools each end in the singular `CalendarItem`.